**Q: We blend Claude's web search answers with paragraphs from our own editors before publishing a newsletter. Do the source links still have to appear?**

That depends on whether the output is changed. When you show output from the Claude API's web search tool directly to end users, citations to the original source must be included. Your newsletter falls under the second case: the output is modified, which covers reprocessing it or combining it with your own material before people see it. There, display citations as appropriate, based on consultation with your legal team.

The data is available either way. Citations are always enabled for web search on the Messages API, and each `web_search_result_location` supplies the `url` and `title` of the cited source.